**Q: fakechat sits under `/external_plugins` in the anthropics/claude-plugins-official repo, so it's a third-party plugin, right?**

No, fakechat is one of Anthropic's channel plugins. The folder name is what misleads people. According to the README of the anthropics/claude-plugins-official GitHub repository, `/external_plugins` holds two kinds of things: third-party plugins added before submissions moved to claude.ai/directory/manage, and Anthropic's channel plugins, which are Discord, fakechat, iMessage and Telegram.

The other folder, `/plugins`, holds internal plugins developed and maintained by Anthropic. fakechat, a simple browser UI for testing the channel contract with a Claude Code session, is in `/external_plugins` together with the three other channel plugins, and its documentation is at `external_plugins/fakechat/README.md`.